**Pocket reference: names, IDs and return values in the project tag calls (Python SDK)**

Claude Enterprise organizations label claude.ai projects with project tags, which pair a tag key (a category such as `cost_code`) with a value (such as `CC-4410`). The Admin API for them is in beta for eligible organizations, and the SDK sends the `ce-project-tags-2026-10-09` beta header for you.

| Goal | Method under `client.beta.organization.apps` | Tag key is given by | Returns |
|---|---|---|---|
| Add a value to a tag key's list | `project_tag_keys.values.create` | `tkey_` ID | `project_tag_value` |
| Set, change or remove a project's tags | `projects.tags.update` | name | `project_tags` |
| Read a project's tags | `projects.tags.retrieve` | not needed | `project_tags` |

```python
import anthropic

client = anthropic.Anthropic()

client.beta.organization.apps.project_tag_keys.values.create(
    "tkey_011CApj74oBi3YEPAowfXi4W",
    value="CC-4410",
)

client.beta.organization.apps.projects.tags.update(
    "claude_proj_01KGp4eZNug9ri4kE35RSppq",
    tags={"cost_code": "CC-4410"},
)
```

The first call is needed only when the tag key accepts listed values alone and `CC-4410` is missing from its list. It handles one value per request. An owner with many values to load can import a CSV file at `https://claude.ai/admin-settings/tags` instead. Tag key names and values are visible to the whole organization, so nothing sensitive belongs in them.

The second call names only `cost_code`, so other tags are untouched. If the project already had `team` set to `research`, the reply shows both, because it always carries the complete set after the change:

```json
{
  "type": "project_tags",
  "claude_project_id": "claude_proj_01KGp4eZNug9ri4kE35RSppq",
  "tags": {
    "cost_code": "CC-4410",
    "team": "research"
  }
}
```

A read returns this same shape. After a removal, `tags` lists whatever remains.